**Who actually owns AI at TAMKO Building Products? Is it just left to whoever's interested?**

It has named owners. In an interview with Anthropic, CEO David Humphreys said TAMKO gave AI real owners, "the same way we would any other operational priority." He described two of those roles at the roofing shingle maker. An AI Architect inside the IT department builds the connections to TAMKO's systems and secures them. Above that, an executive steering committee meets monthly, and its job is to make sure TAMKO spends first on the work with the biggest payback.